**Test setup** leaves IAM role policies out of what it reads when the Claude Console checks Enterprise Frontier Safeguards (beta) customer-owned storage on Amazon S3. It doesn't read the permissions or the trust policy of any role, so passing it gives no confirmation that those policies match the CloudFormation template. If your own tooling created the roles, compare the permissions and the trust policy of every role with the template yourself.